**Tax Season Organizer: sensitive identifiers**

One guardrail of the `tax-season-organizer` skill in Anthropic's small-business plugin covers personal data. Claude is told never to reproduce a contractor's SSN (Social Security number), or a full bank or card number, in the accountant packet, the chat or a rendered page. A business EIN (employer identification number) on a 1099 is the one designed exception. The skill points to the plugin's shared file `../../shared/personal-data.md` for this rule.